**`include_inherited` and its spellings in each SDK**

`include_inherited` is an option on Get Slack Channel in the Claude Tag API, a Claude Enterprise beta. Java and PHP write it `includeInherited`, while C# and Go write it `IncludeInherited`. When a request leaves it out, the response contains stored values, and a setting that the channel inherits appears as `null` in the JSON. Such a `null` therefore doesn't answer whether Claude is on in the channel. That answer comes from reading what applies in the channel.